**Q: Thinking blocks keep getting dropped after we reload a chat from storage, yet the text looks identical to me. Where should I look?**

Look at the save-and-load path. On Claude API models with preserved thinking, such as Claude Fable 5.2, each thinking block must match the conversation that produced it, and the check tolerates only a limited, listed set of differences. A round trip through ORM objects, dataclasses or a "normalize" pass can introduce drift that is hard to see:

- interior whitespace changes
- numbers are formatted differently
- keys are coerced
- string content becomes blocks, or blocks become a string

Store wire bytes instead: the `messages` array exactly as sent and the assistant content exactly as received. Replay from that copy, never from a rebuilt domain model.